Executives, deal leads and the working team on an M&A deal can each receive a brief written for their tier, which is the job of the deal-team-summary skill in Anthropic's Corporate Counsel Plugin. For teams that use Luminance or Kira, the same M&A module offers an integration that pairs bulk extraction with a quality-assurance (QA) layer, and that skill is called ai-tool-handoff.